The customer-escalation skill in Anthropic's customer-support plugin quantifies an issue's business impact along five dimensions. Breadth asks how many customers or users are affected and whether that number is growing. Depth separates customers who are blocked from those who are inconvenienced. Duration is how long the issue has been going on. Revenue covers ARR (annual recurring revenue) at risk and pending deals affected. Time pressure asks whether there is a hard deadline.